**Finding prompt submissions in Claude Code telemetry**

To see when prompts were submitted in Claude Code and how long they were, look in the OpenTelemetry logs/events export, which requires `OTEL_LOGS_EXPORTER` to be configured. Each record has an ISO 8601 time in `event.timestamp`, a length in `prompt_length`, a per-process ordering number in `event.sequence`, and the standard attributes. Records are also written for turns Claude Code begins by itself, so their count is not limited to prompts that a person submitted. The event holding these fields is `claude_code.user_prompt`, with `event.name` equal to `"user_prompt"`.